A consultant must report to a client how well his pipeline captures links between things, such as who commanded which mission. The scores in his notebook only seem to cover names.

That matches the Claude Cookbook knowledge graph guide: its notebook evaluation cell scores entities only. A standalone Python script also scores relations, the typed edges between entities. He runs it from the repo root:

```
uv run python capabilities/knowledge_graph/evaluation/eval_extraction.py
```

One caveat belongs in his report. The script matches relations on (source, target) pairs and ignores predicate wording, the label on the edge such as "commanded" or "part of". An edge that joins the right two entities counts as a match whatever its label says. The relation recall that the script reports is therefore an upper bound, and he should present it as one.